**Q: Which products does Claude Academy cover? I assumed it was only about chatting with Claude.**

Conversation with Claude is one of five product areas at Claude Academy (academy.claude.com), the free learning site from Anthropic's education team. The five are:

- **Claude**, a thinking partner in conversation.
- **Claude Cowork**, for handing off a task and coming back to the results.
- **Claude Code**, for building software with Claude.
- **Claude Tag**, for team work delegated by tagging Claude in Slack.
- **Claude Platform**, for building Claude into your own products with the API, Claude Console, and MCP.

A developer writing software would look at the Claude Code material, while a team that works in Slack would look at the Claude Tag material.